**Q: I want to override a rate limit for one workspace. From `anthropic_rate_limits` I see two identifiers, and I assume `rate_limit_id` wants the group's one. Correct?**

No, `rate_limit_id` takes the other one. In the `anthropic_rate_limits` data source of the Anthropic Terraform provider, each element of `items` has its own `id`, which identifies the rate-limit entry. That item `id` is the value you pass as `rate_limit_id` to set a workspace's overrides for the group.

The group's own identifier, `group.id`, is a separate value. The item `id` is stable within an organization but differs between organizations, so an entry identifier read from one organization will not match the one in another. Read it from the organization that you are configuring.